The branded healthcare consult scenario, part of the Android Meeting SDK skill in the Zoom plugin for Claude, lays out a two-stage approach to the meeting interface. An app following it starts with the default UI, and the reason given for that choice is reliability. Custom UI is phased in afterward, where it provides constrained controls and guided workflows.